"Managed MCP servers", on the Connectors page under Desktop 3P in the Enterprise Admin Console, supplies servers to the Claude for Microsoft 365 add-in, but only those that meet every one of these conditions. "Transport" is "Streamable HTTP", or "SSE (legacy)" if the server also accepts Streamable HTTP. "URL" and "Headers" contain no placeholder in double braces, such as `{{name}}`. "Tool policy" has no rules. "Headers helper script" is empty. "OAuth" is "None" or "Auto-register (dynamic client registration)".